**When I rebuild the assistant message for the follow-up request, is copying just the tool call enough? The reasoning seems like something only I would read.**

It isn't enough. During tool use with thinking on, the Claude API requires the `thinking` blocks of the last assistant message to come back in the next request. There's no need to rebuild the message. In Anthropic's Python SDK, where `response` is the reply that contained the tool call, reuse its whole `content` array:

```python
{"role": "assistant", "content": response.content}
```

Passing the array unchanged keeps the `thinking` and `tool_use` blocks as they came. It also works when adaptive thinking skipped thinking and no such block exists. A block whose `thinking` field is empty, the default on Claude 4.7 and later models, still has to go back.